A hostname that doesn't exist and an address that isn't publicly routable produce the same message when delivery to an Anthropic telemetry destination fails: `invalid address`. Other failures are described with messages such as `timeout`, `connection failure`, `TLS failure`, `temporary DNS failure`, `redirect (status 301)` and `HTTP error (status 503)`. These messages appear in `delivery_health.traces.last_error`, an attribute of the `anthropic_beta_telemetry_destinations` data source in the Anthropic Terraform provider.